Searching Anthropic's PHP ticket routing example for `classification_prompt` turns up nothing, and a developer at a WordPress theme marketplace wonders whether the step is missing. A teammate had described the code from the Python version.

The step is there under another spelling. The examples that classify support tickets through the Claude API name their variables differently by SDK language. The prompt sent to Claude is `classification_prompt` in Python, `classificationPrompt` in TypeScript, C#, Go and Java, and `$classificationPrompt` in PHP.

The known category label that the evaluation function takes from each test case follows the same grouping: Python uses `actual_intent`, the TypeScript, C#, Go and Java versions use `actualIntent`, and PHP uses `$actualIntent`. The developer should search the PHP code for `$classificationPrompt` and `$actualIntent`, inside the function that PHP names `classifySupportRequest()`.